**Is Helm mandatory for the Claude Enterprise MCP tunnel on Kubernetes, or do I have alternatives?**

You have three routes. The first is `helm install`. The second is an Argo CD Application that points at the chart. The third is rendering the chart to `rendered.yaml` with `helm template` and applying it with `kubectl apply -f rendered.yaml` or Kustomize.

That third route carries a condition: `kubectl apply` and Kustomize work only with the **Your own server certificate** option, in which you create a dedicated CA and issue and renew the proxy's certificate yourself.

After a Helm, `kubectl apply` or Kustomize install, check the rollout with:

```bash
kubectl -n mcp-tunnel rollout status deployment/mcp-tunnel
```

On Argo CD, you continue once the pods are Ready.